`api_key_id` and `admin_api_key_id` identify the key behind an activity in the Claude Compliance API Activity Feed, and each belongs to its own actor type. `admin_api_key_id` comes with `admin_api_key_actor`, used when an organization admin manages users, invites, workspaces or API keys with an Admin API key. `api_key_id` comes with `api_actor`, used for Claude API requests made with a customer-issued API key and for Compliance API calls. Those Compliance API calls are `api_actor` whether the caller holds a Compliance Access Key or an Admin API key.